Hours went into guessing the right name and type strings for a log-cleanup utility written in Go. Its author wants Claude to propose shell commands and assumed those strings had to be typed in by hand.

For most Anthropic-defined tools in the Anthropic Go SDK, nothing has to be filled in. `Name` and `Type` are `constant.*` types, and their zero value marshals correctly into the request, so an empty literal declares the tool. The bash tool looks like this:

```go
Tools: []anthropic.ToolUnionParam{
    {OfBashTool20250124: &anthropic.ToolBash20250124Param{}},
},
```

Bash is client-executed, which means that the utility handles the resulting `tool_use` blocks locally. One exception to the empty literal matters if the utility grows: the tool-search params, `ToolSearchToolRegex20251119Param` and `ToolSearchToolBm25_20251119Param`, have a `Type` that is a string enum, and the developer must set it.